The scientific-problem-selection skill, part of Anthropic's Bio-Research plugin, names graduate students as its primary audience. It suggests they use it when choosing thesis projects, for qualifying exams and for committee meetings. Their focus within the nine-skill framework is Skills 1-3 (ideation, risk, impact) plus Skill 9 (complete workflow), and the timeline is 2-4 weeks for comprehensive planning.